**Q: Quick timeline check: the Claude Partner Network started in March 2026 and the Services Track came later, right?**

A: Yes, that order is correct. Anthropic launched the Claude Partner Network in March 2026, alongside a $100 million investment, and followed it with a Services Track in June 2026. The Services Track was added to help enterprise buyers find the right firms to put Claude to work inside their business. Anthropic presented both launches as support for a goal it has stated for itself, which is to be the leader of AI enablement. It recounted this timeline on July 23, 2026, when it announced an expansion of the Claude Certification Program.